Is a session stalled, or is a tool call just taking a long time? A TypeScript Agent SDK app on v0.3.214 or later can tell from a signal that arrives at 30-second intervals during tool calls in the main conversation, stating which tool is running and how many seconds have elapsed. Two gaps apply: nothing is sent for tool calls made inside a subagent, and Claude Code versions earlier than v2.1.257 also sent nothing for a foreground Agent tool call. The signal is a `tool_progress` message with `heartbeat: true`.

```typescript
import { query } from "@anthropic-ai/claude-agent-sdk";

let lastHeartbeat = Date.now();
for await (const message of query({ prompt: "Run the build" })) {
  if (message.type === "tool_progress" && message.heartbeat === true) {
    lastHeartbeat = Date.now();
  }
}
```